**Recents and Library for older Cowork tasks**

**Recents**, at claude.ai/chats, lists chats and Claude Cowork tasks together in the unified Claude experience, where chat and Cowork share one conversation. It is the place to find older Cowork tasks by name, because search doesn't include them. Accounts that have the new look find those tasks in **Library**. The unified experience covers Pro, Max, and Ultra plans, and Team and Enterprise plans where **Chat and Cowork unified** is turned on.